One Google Cloud project holds everything that a call-center software company runs on Claude, and at the company's request Anthropic keeps none of that data. An engineer is now assigned to turn on the healthcare configuration and hopes to do it in the same place.

The existing arrangement is zero data retention (ZDR), available on request on Claude Models on Google Cloud (Anthropic managed). The new item is HIPAA readiness, and enabling it in the Claude Console requires an organization without ZDR. The current organization doesn't qualify.

She sets up a separate Anthropic organization in another Google Cloud project. That organization needs active negotiated pricing with Anthropic of its own, so she raises pricing with the account representative early. She then opens the Claude Console with `roles/claude.admin`. Once enabled, HIPAA readiness is permanent for that organization.